A follow-up message in a conversation where Claude Opus 5.6 gave guidance has to carry that guidance forward, even though it reached your code as an opaque string. No decryption happens on the client. You resend the block exactly as received, and the server decrypts the advice for the executor model doing the work. This is how the Claude Messages API's beta advisor tool behaves with `claude-opus-5-6` as advisor, and the variant is called `advisor_redacted_result`:

```json
{"type": "advisor_tool_result", "tool_use_id": "srvtoolu_abc123", "content": {"type": "advisor_redacted_result", "encrypted_content": "..."}}
```